**Content parts outside the OpenAI SDK compatibility layer's support**

The OpenAI SDK compatibility layer, through which official OpenAI SDKs call the Claude API, supports neither audio inputs nor file inputs. It does not skip them quietly, as it does with many other unsupported fields. A request whose messages include a content part of type `input_audio` or `file` is answered with a 400 error.